**`SdkBeta` (TypeScript Agent SDK)**

`SdkBeta` is the TypeScript Agent SDK type that lists the available beta features. A feature from this list is turned on by way of the `betas` option. The type is a single string literal rather than a union of several, so `"context-1m-2025-08-07"` is the only value it allows.

```typescript
type SdkBeta = "context-1m-2025-08-07";
```